**The catalog-listings skill: scope and working method**

Anthropic's GitHub repository `anthropics/commerce-agents` contains two commerce agents built on Claude: a shopping agent for customers and a merchant agent that a business's staff use to run the back office. The merchant agent's instructions for listing content are in a skill called catalog-listings, kept at `merchant-agent/skills/catalog-listings/SKILL.md`. The skill's description sets out its scope:

```
---
name: catalog-listings
description: Creating and improving listing content, meaning titles, descriptions, attribute completeness, categorization fixes, image callouts written as text, edits from material the operator supplies, and content-quality audits and bulk fixes across many listings. Not needed for questions about how a listing is performing.
---
```

Two boundaries are worth remembering. A question about a listing's performance does not call for this skill. Price and stock values also fall outside it, since they belong to the pricing and inventory flows. Some fields are protected as well: a compliance note or a tax category is the kind of field that the guardrail holds back.

Within that scope the method has three steps. Claude is told to read the listing record, write the weak or missing content out in full, and stage the result with the `stage_listing_update` tool. Staging means that the edit is proposed but not yet applied. The live listing changes only after the operator, the staff member working with the agent, approves it.

The first step depends on a specific tool. Before proposing any edit, Claude is instructed to fetch the record with `get_listing`. The reason given is that an edit rests on the listing's attributes, its description and its review snippets, and those are held in the record. A row in a list of search results does not carry them.